**How to go from an idea to classroom material with Brisk Teaching in Claude**

Teachers who want their classroom toolkit inside Claude can use Brisk Teaching, a connector listed in the Claude marketplace on claude.com. It turns ideas into teaching resources, standards-aligned materials and interactive activities for students. The steps below follow the workflow that its marketplace listing describes.

1. **Add the connector.** Open the Brisk Teaching listing and select "Add to Claude."
2. **Describe what you need.** A description is the starting point, whether the goal is a quiz, a standards-aligned lesson, an interactive student activity or something else that Brisk creates.
3. **Let Brisk build it.** The listing says that Brisk builds the material in your account and that it comes with easy-to-share links.
4. **Edit and refine.** You can change the material before students see it.
5. **Bring it to students.** The timing is yours; in the listing's words, "whenever you're ready."

The connector supplies nine tools, and several share a subject in their names. Three end in `boost_activity`: `create_boost_activity`, `get_boost_activity` and `finalize_boost_activity`. Two end in `teaching_resource`: `create_teaching_resource` and `get_teaching_resource`. The remaining four each name a different subject: `generate_next_ideas`, `create_batch_feedback_assignment`, `list_standards` and `get_teacher_context`.